**Q: I'm new to this. If someone uploads a photo to Wedia's platform, what do they have to do to get Claude to tag it, and what comes back?**

A: It takes a single click. Wedia integrated Claude into its digital asset management (DAM) platform to analyze and describe the images that clients upload. The click sends the image through Claude's vision capabilities and generates metadata, meaning descriptive information attached to the image. That metadata includes captions, object detection, scene description and other attributes. Olivier Grenet, Wedia's CTO and co-founder, described it this way in Anthropic's case study: "An image passes through Claude's Vision model with the click of one small, magnificent button and brings back a lot of information."